**Q: Some tests fail only because my laptop is missing a tool, and one suite won't start at all. Those get excused, don't they, since the code itself is fine?**

They are not excused. In the code-modernization plugin's `modernize-verify` command for Claude Code, a test failure caused by the machine, such as a missing tool or a sandbox limit, is still a failure. Claude explains the cause in that suite's `note`. If the toolchain will not run at all, the suite is recorded with `"executed": 0` and a `note` saying why. The command gives each module a verdict of PROVEN, PARTLY PROVEN or NOT PROVEN, and nothing executed means NOT PROVEN. It is never treated as a pass.